A developer who wants to know what has changed in the email-agent demo from anthropics/claude-agent-sdk-demos can read one record that lists every notable change: the project's changelog. Version numbers there, such as 1.0.0, follow Semantic Versioning 2.0.0, which the project adheres to. The layout of that record takes Keep a Changelog, version 1.0.0, as its basis.